**What format does the Managed Agents session tool runner want for tools in TypeScript? Which imports?**

Define each tool with `betaZodTool`, imported from `@anthropic-ai/sdk/helpers/beta/zod`, and import `z` from `zod/v4`. You supply a `name`, a `description`, an `inputSchema` built with `z.object`, and an async `run` function that does the work.

```typescript
import { betaZodTool } from "@anthropic-ai/sdk/helpers/beta/zod";
import { z } from "zod/v4";

const runTests = betaZodTool({
  name: "run_tests",
  description: "Run the test suite",
  inputSchema: z.object({ test_path: z.string() }),
  run: async () => "All 42 tests passed.",
});
```

The `name` must match the custom tool's name on the agent. In this case the agent was created with a `type: "custom"` tool named `run_tests`. Pass the result in the `tools` array of `client.beta.sessions.events.toolRunner`, which runs allowed custom tool calls and sends their results.